A pull-request review bot works on open-source repositories. At startup it reads the repository's `AGENTS.md` and pastes the text into the system prompt, although any contributor can edit that file.

For the Claude API, the test is whether the user would expect Claude to trust the text. An `AGENTS.md` or `CLAUDE.md` that other people can edit may fail that test, and so may stored memory. The risk is indirect prompt injection, in which instructions planted in outside content reach the model.

Text that fails the test should be sent only inside a `tool_result` block, the block that carries a tool's output back to Claude. This covers the first version of the file as well as later edits. The text does not belong in a `role: "system"` message or in the text of a user message, and in new conversations it does not belong in `system`.